`/commercial-legal:review` is the command for the `review` skill in the Commercial Counsel plugin (commercial-legal), which Anthropic publishes in its claude-for-legal GitHub repository. The skill checks an inbound vendor agreement, non-disclosure agreement (NDA) or SaaS subscription against the team's own playbook. It sends the agreement to whichever specialist skill fits, from vendor-agreement-review, nda-review and saas-msa-review, and then integrates the results into a single memo.